# Decision guide: git access and sign-ins behind the Agent Proxy

Use this guide when Claude Code self-hosted runners send traffic through the self-hosted Agent Proxy (public beta) and sessions work with git repositories. A Claude Tag bundle, mentioned below, is where you allow hosts for sessions and store credentials for them.

**Which git version is installed?** Runners need git 2.31 or later, alongside Claude Code v2.1.352 or later. A runner that uses Anthropic-managed git has that feature's own requirements to meet.

**Does the runner clone over HTTPS without Anthropic-managed git?** Unless a `checkout` hook prepares the repository, the clone goes through the proxy, and the machine's own git sign-in doesn't go with it. If the git host asks for a sign-in, add a credential for that host to a bundle.

**Should a `checkout` hook do the clone instead?** On a runner without Anthropic-managed git, the hook's own clone bypasses the proxy. The runner egress rule, which limits what runners can reach, blocks it.

**Can the sign-in live on the image?** Sessions run as the runner's user. A `.netrc` entry, or any sign-in that you don't want sent through the proxy, stays off the image, and a sign-in that sessions need becomes a bundle credential. The runners' cloud identity and Kubernetes service account must also hold none of the rights ruled out to protect the Agent Proxy VM and its disk.

**Does git use a custom CA file?** Where the runner sets `GIT_SSL_CAINFO` or `http.sslCAInfo`, put the proxy's interception certificate authority (CA) in that file too. Programs other than git need `NODE_EXTRA_CA_CERTS` pointing to a file with the proxy's CA certificates, and `SSL_CERT_FILE` and `REQUESTS_CA_BUNDLE` pointing to the full system bundle with those CAs added.